Tomás maintains a nightly report of files exported from Claude, and the column with file names has stopped filling in. His script reads `filename` from `claude_file_exported` activities in the Compliance API activity feed (`GET /v1/compliance/activities`). That field is deprecated and no longer populated.

The replacement is a lookup. Where the activity includes `claude_file_id`, such as "claude_file_01HX...", Tomás resolves the name through the Compliance API files endpoint. This won't cover every row, because sandbox and desktop exports carry no file ID, which leaves nothing to look up that way. His script should check for `claude_file_id` first, fetch the name when the ID is present, and accept rows without a name when it is missing.